A month's report might list Market analysis with `CC-4410` at $864, Contract review with `CC-4410` at $300, Office move with `null` at $150, and a $500 row with `null` in both columns. Each row is one combination of claude.ai project and `cost_code` value that had usage or cost, and `null` stands for no project or no value. This layout results from grouping by both project and project tag, a beta option that the Usage and Cost Analytics API offers Claude Enterprise organizations.